Capital structure weights for WACC (weighted average cost of capital) in Task 3 of the initiating-coverage skill, part of Anthropic's anthropics/financial-services repository, are set from market values, not book values. The one exception is debt, where book value is used if the bonds are not traded.

```
Market Value of Equity (E) = Share Price × Shares Outstanding
Market Value of Debt (D) = Total Debt (use book value if bonds not traded)
Total Value (V) = E + D

Weight of Equity = E / V
Weight of Debt = D / V
```